**`toggleMcpServer()` and in-flight tool calls**

`toggleMcpServer()` on the TypeScript Agent SDK's `Query` object has an extra effect on in-process MCP servers, the ones created with `createSdkMcpServer()`. On Claude Code v2.1.286 or later, disabling such a server disconnects it, removes its tools, and fails any of its tool calls that are still running. Claude receives an error result for each of those calls immediately. It doesn't wait for your handler to return first.